**`mcp-client-2026-11-21` beta header in the Ruby SDK**

`mcp-client-2026-11-21` is the beta header to send, in place of earlier MCP (Model Context Protocol) beta headers, for images in MCP tool results. The Anthropic Ruby SDK added this in version 2.23.0 on 2026-12-18. In the beta types, each item of `mcp_tool_result` content became either a text block or an image block, so code written on the assumption of text has to check every item's type.